**Q: My understanding is that legal-builder-hub checks a community skill before it's allowed to run, rather than just copying it in. Is that right?**

That's right. In the legal-builder-hub plugin from Anthropic's anthropics/claude-for-legal repository, the command that installs a community skill from a registry is:

```
/legal-builder-hub:skill-installer
```

The plugin's cold-start-interview skill describes the install this way: "Add a community skill to your environment — license-gated and allowlist-checked before it runs." So there are two gates ahead of the first run, one on the skill's license and one against the allowlist. The plugin's README describes the allowlist as an admin-controlled file, `allowlist.yaml`, that covers registries, publishers and MCP connectors.